**Reusing one agent definition with different MCP credentials**

Several sessions can run from a single agent definition while each authenticates to a Model Context Protocol (MCP) server with separate credentials, and the definition itself holds no secrets. This works because server names and URLs are declared when the agent is created, whereas credentials arrive later, when a session is created and points to a vault registered in advance. The MCP connector of Claude Managed Agents, currently in beta, is designed around this separation of agent creation and session creation.